**How much of my Claude app should I mock for an eval? My instinct from unit testing is to stub every dependency.**

Mock far less than that. The stubbing fallback for evaluating a Claude-powered app is a thin test-mode wrapper around the app's entry point, and it replaces only the dependencies that touch production: database writes, outbound emails and other external side effects. Everything else stays real, including retry logic, tool wiring and context assembly, because that code is part of what the eval measures. Take a support assistant that drafts a reply and then emails it. The wrapper would swap out the email send and the database write, while the app builds its context and calls Claude exactly as it normally does.